The append-only rule for Claude API conversations says that new content goes at the end and that nothing already sent gets edited. It exists to protect the prompt cache, which can restart when earlier content changes. Rewording a past user message, shortening an old tool result or removing an earlier turn all count as edits to content already sent. After a restart, the lower time to first token that a cache read provides can be lost for the affected part of the prompt.